`anthropic.Model` in the Anthropic Go SDK is an alias for `string`. As a result, the `Model` field of a Claude API request accepts a plain model id, such as `"claude-opus-5-6"` for Claude Opus 5.6. String ids are valid for every model, whichever version of the SDK is installed.

```go
params := anthropic.MessageNewParams{
    Model:     "claude-opus-5-6",
    MaxTokens: 16000,
    Messages: []anthropic.MessageParam{
        anthropic.NewUserMessage(anthropic.NewTextBlock("What is the capital of France?")),
    },
}
```